**Questions and answers: tracking the state of a review case**

*How does the Claude platform's beta Compliance API represent whether a review case is open?*
Through `BetaComplianceReviewCaseStatus`. A case's status is either a `BetaComplianceReviewCaseOpen` or a `BetaComplianceReviewCaseClosed`.

*What do "open" and "closed" mean when filtering?*
They describe whether Anthropic is waiting. In `BetaComplianceReviewCaseStatusFilter`, the value `"open"` selects cases where Anthropic is waiting for a response, and `"closed"` selects those that Anthropic has stopped waiting on.

*Is there a record of why a case closed?*
Yes. The `BetaComplianceReviewCaseCloseReason` object gives the reason that a review case closed.

*Can a list of cases be sorted by recent activity?*
It can. `BetaComplianceReviewCaseOrderBy` is the field by which a list of review cases is sorted. Choosing `"updated_at"` orders the list by each case's last change. The other option, `"created_at"`, orders it by the time at which Anthropic sent each case.

*How can a client tell what Anthropic did about a case?*
The type `BetaComplianceReviewCaseAction` describes an action that Anthropic took, either on the flagged traffic or because of the case. The listed forms are a refusal (`BetaComplianceReviewRefusalAction`), a warning letter (`BetaComplianceReviewWarningLetterAction`) and an organization ban (`BetaComplianceReviewOrganizationBannedAction`).

*Is that set of actions fixed?*
No. Additional types can appear, so a client should accept an action type that it doesn't know.